A narrow custom tool takes over from a `limited` sandbox call in Claude Managed Agents (beta) when the agent needs the Claude API result during the session. Three properties define the replacement. The tool is kept narrow, your application runs it, and your application checks the tool's input. Because the application makes the Claude API call, the call no longer comes from code inside the sandbox.